**Where do I switch Claude's unprompted Slack replies on or off, and do I have to update it in several places?**

Once is enough. Claude Tag offers three places, all of which change the same per-channel setting, so an edit in one shows up in the others:

1. **In Slack:** ask Claude in the channel, and it confirms the change.
2. **On the channel's Configure page:** open the **Configure** link in the footer of any Claude reply there, switch the **Respond automatically** toggle, and click **Save**.
3. **In admin settings (Owners and Claude Tag admins):** go to **Organization settings > Claude Tag**, select the channel on the **Channels** tab, and switch **Respond automatically** on its **General** tab.

If **Channel member edits** is set to **Block**, Claude declines requests in Slack, and channel members can't change the setting on the Configure page.